pdfjs-dist is the package of PDF.js, Mozilla's JavaScript library for rendering PDFs in the browser, and it is under the Apache License. Code imports it as a namespace called `pdfjsLib`. The PDF skill reference in Anthropic's anthropics/skills repository marks the worker configuration as important for performance and sets it by assigning a script path to `GlobalWorkerOptions.workerSrc`:

```javascript
import * as pdfjsLib from 'pdfjs-dist';

// Configure worker (important for performance)
pdfjsLib.GlobalWorkerOptions.workerSrc = './pdf.worker.js';
```